Ravi, a product designer on a Claude Team plan, has about 90 projects at claude.ai/design. He sees only some of them in the Artifacts tab in Claude and fears the rest are gone.

They aren't. His projects belong to standalone Claude Design, and existing projects stay at claude.ai/design until it closes on December 14, 2026. Up to 60 of them also appear in the Artifacts tab, which explains the shorter list.

For Owners on Team and Enterprise plans, there are two different controls to tell apart. Until it closes, standalone Claude Design has its own setting in Organization settings > Claude Design. That setting is separate from the Design template, a starting point for new artifacts managed under Templates in Organization settings > Artifacts. A project that Ravi moves to Claude becomes an artifact.